**How far back can I stretch the dates on Get Chat Project Usage? I'm hunting for a missing project name.**

The range can start as early as January 1, 2026. Widening it can help for IDs that start with `claude_proj_` in Usage and Cost Analytics API reports by project and project tag (beta, header `analytics-usage-cost-2026-08-24`).

Get Chat Project Usage leaves out any project with no chat activity between `starting_date` and `ending_date`. Those parameters are `startingDate` and `endingDate` in Java and PHP, and `StartingDate` and `EndingDate` in C# and Go. If the project had chat activity outside your original dates, a wider range can return its name. IDs that start with `chan_` need Get Project Usage instead.